Dana, a backend developer, watched a friend at another company get quicker Claude answers in Code sessions and can't find the same option on her work laptop. Her IT team configures devices through a Claude apps gateway.

That explains it. Fast mode in Claude Desktop on third-party (3P) gives faster answers at the same quality for a higher per-token price, and it depends on an administrator marking a model with `supportsFastMode` in the model list (version 20.10192.0 or later). On a device that a Claude apps gateway configures, the gateway delivers the model list and has no way to mark models in it, so fast mode stays off. It is also unavailable in any session started through a corporate launcher. This differs from an LLM gateway used as the provider route, where the setting does work.